**My understanding is that the actual data handover in the dsar-response skill waits until identity checks and exemption review are finished. Correct?**

Correct. In the dsar-response skill of the privacy-legal plugin in Anthropic's claude-for-legal repository, the substantive response letter (Step 5b) is the actual disclosure, deletion confirmation or portability export. It goes out only after identity verification is complete and both the data location work (Step 3) and the exemption analysis (Step 4) are done. Its timing is the statutory deadline, or the internal SLA if that is tighter. This letter is separate from the earlier acknowledgment (Step 5a), which confirms receipt of the Data Subject Access Request without disclosing anything substantive.